**Claude Code asks once to approve a key**

A developer connecting Claude Code to the organization's LLM gateway may be asked, a single time, whether to approve a key. The answer depends on what that key is. Accepting is right when it is the developer key and the gateway takes its credential from the `x-api-key` header. The key in question is the value of the `ANTHROPIC_API_KEY` variable.